**Q: Which tool type goes in `tools` so that one Claude Managed Agent can call other agents? I can't find a "subagent" tool.**

There isn't one to add. Delegation in Claude Managed Agents (beta, header `managed-agents-2026-04-01`) is configured with `multiagent`, a top-level field on `agents.create()` and `agents.update()` that sits beside `tools`, never inside it. Set its type to `multiagent_20261001` and list the agents that your coordinator may delegate to (its roster) in `subagents.predefined_agents`, which takes up to 20 entries. In Python:

```python
lead = client.beta.agents.create(
    name="Research lead",
    model="claude-opus-5-6",
    system="Delegate source reading to the researcher. For hundreds of documents, start a workflow run.",
    multiagent={
        "type": "multiagent_20261001",
        "subagents": {"type": "enabled", "predefined_agents": [researcher.id]},
        "workflows": {"type": "enabled"},
    },
)
```

Amazon Bedrock is the exception: there `multiagent` accepts only the older `coordinator` type, `{"type": "coordinator", "agents": [...]}`.